**What should a Claude API cost profile say about model choice? I've only written down the model name.**

Add three more items. Record the `effort` level that the requests use. Record whether the model or the `effort` level was ever swept against an eval, meaning tried at several settings and scored on your own test set. And note whether the model is a generation or two behind the current one in its tier, because moving up to the current model is a cost lever.

Judge all of this by cost per completed task: a model with a higher sticker price can be cheaper if it finishes the job in fewer turns. Model and effort changes are tradeoffs that alter what the model can do, so they come after free wins such as prompt caching.